# Worked example: tracing the permissions of one session

A developer on Claude Models on Google Cloud (Anthropic managed) runs an agent session with a self-hosted sandbox worker. Each call is checked against one Google Cloud IAM permission, bundled in `roles/claude.viewer`, `roles/claude.user` or `roles/claude.admin`.

1. **Start the session.** `POST /v1/sessions` needs `sessions.create`, so the developer holds User or Admin.
2. **Attach a resource and send an event.** `POST /v1/sessions/{session_id}/resources` and `POST /v1/sessions/{session_id}/events` both need `sessions.update`. The same permission would cover editing the session with `POST /v1/sessions/{session_id}`, changing a resource, or removing it with `DELETE /v1/sessions/{session_id}/resources/{resource_id}`.
3. **Let the worker run.** `environments.processWork` handles the work queue, but the worker needs more. For example, it downloads the agent's skills under `skills.get`, reads the session and events under `sessions.get`, and returns tool results under `sessions.update`.
4. **A teammate follows along.** With only Viewer, the teammate finds the session through `GET /v1/sessions` (`sessions.list`) and watches `GET /v1/sessions/{session_id}/events/stream` (`sessions.get`). That second permission also covers past events, resources, threads, and thread events and streams, and Viewer can read the full history of any session, beyond this one.
5. **Clean up.** Archiving needs `sessions.archive`, and `DELETE /v1/sessions/{session_id}` needs `sessions.delete`.

Of the six session permissions, the teammate used the two that all three roles share. The create, update, archive and delete permissions belong to Admin and User only.